# What MCPB manifests lack, and what they use in its place

MCPB packages a local stdio MCP server with its runtime. The `build-mcpb` skill in the `mcp-server-dev` plugin names four things that the v0.4 manifest does not have, each with a replacement.

| Absent from MCPB | What to do |
|---|---|
| `entry` | Declare `entry_point` inside `server`. |
| `minHostVersion` | Declare `compatibility.claude_desktop`. |
| Auto-prefixed variables such as `MCPB_CONFIG_*` | Map config to env in `server.mcp_config.env`. |
| A `permissions` block | Enforce boundaries in the tool handlers. |

The host version belongs to `compatibility`, the block that gates installation:

```json
"compatibility": {
  "claude_desktop": ">=1.0.0",
  "platforms": ["darwin", "win32", "linux"],
  "runtimes": { "node": ">=20" }
}
```

`claude_desktop` is a semver range, and an older host cannot install the bundle. `platforms` allowlists operating systems and is a subset of the three values shown. `runtimes` states required runtime versions; a Python equivalent is `{"python": ">=3.11"}`.

Environment variables receive no automatic names. A server reads exactly what its manifest declares, so the line `"ROOT_DIR": "${user_config.rootDir}"` in `mcp_config.env` takes the user's install-time `rootDir` value and delivers it as `process.env.ROOT_DIR`.

Permissions differ from the other three cases because no manifest field takes their place. The manifest cannot scope filesystem, network or process access, and the server runs with the full privileges of the user. Limits have to be written into the tool handlers, a topic that the `build-mcpb` skill treats in its `local-security.md` file.